`activity_id` and `type_uid` on an Open Cybersecurity Schema Framework (OCSF) 1.6.0 Entity Management event are chosen from the `action` of the Anthropic Compliance API `org_security_control_attestation_updated` activity:

| `action` | `activity_id` | `type_uid` |
| --- | --- | --- |
| `attested` | `1` (Create) | `300401` |
| `changed` | `3` (Update) | `300403` |
| `renewed` | `3` (Update) | `300403` |
| `cleared` | `4` (Delete) | `300404` |
| `lapsed` | `11` (Deactivate) | `300411` |
| Any other value | `99` (Other) | `300499` |

In the last case, also set `activity_name` to the `action` value.